**Who parses a structured response in Ruby?**

Parsing and validation happen automatically in the Anthropic Ruby SDK whenever a request to Claude includes `output_config`, the parameter that sets a structured output format such as an `Anthropic::BaseModel` class. The response is checked against that model without a separate parsing step in your code. What you get back is an instance of the model, or `nil`, and the `Message` method that hands it over is `parsed_output`.

```ruby
class FamousNumber < Anthropic::BaseModel
  required :value, Float
end

message = anthropic.messages.create( # anthropic is an Anthropic::Client
  model: "claude-sonnet-5-6",
  max_tokens: 1024,
  messages: [{role: "user", content: "give me a famous number"}],
  output_config: {format: FamousNumber}
)

result = message.parsed_output # model instance or nil
```